# Interview pacing in the ai-governance-legal setup skill

The `cold-start-interview` skill configures Anthropic's `ai-governance-legal` plugin by questioning the user and writing a practice profile, the configuration file that the plugin's other skills read. Several of its instructions to Claude concern the pace and form of the questions.

The first is to assume that the answer is probably written down already. A company description, playbook, escalation matrix, style guide, handbook, jurisdiction list or matter portfolio usually exists somewhere, so Claude is to prompt for a link or a paste before asking the user to type from memory. For anything longer than a sentence, the default ask is "Paste a link or a doc, or give me the short version".

A second instruction limits batch size. A turn holds no more than 2-3 answerable prompts, and subparts count: a single question with 5 subparts is 5 questions. The skill's test is whether the user can answer without scrolling. Structured tap-through questions are preferred where possible, since they need neither scrolling nor typing.

Some questions take more than a tap. For these, Claude is told to say "This one needs a typed answer — I'll wait." and to hold the next question until a reply arrives. When a document is requested, the user may paste its contents, share a file path or say "skip for now." A skipped item is flagged as a gap in the practice profile so that it can be filled later.

Those gaps come up again at the end. Before writing the profile, Claude is to list the questions that were skipped or answered with placeholders, ask whether to fill them now or leave them, and wait. Silent gaps are forbidden: each placeholder must be something the user deliberately chose to skip.